# How to make a first nf-core/atacseq run with the bio-research plugin

The bio-research plugin in Anthropic's GitHub repository anthropics/knowledge-work-plugins contains a skill called nextflow-development, and that skill carries a reference page for the nf-core/atacseq pipeline. The page covers version 2.1.2, whose official documentation is at https://nf-co.re/atacseq/2.1.2/. The steps below follow its commands.

**Step 1. Run the test profile.**

```bash
nextflow run nf-core/atacseq -r 2.1.2 -profile test,docker --outdir test_atacseq
```

The plugin's reference expects this to finish in about 15 minutes and to create peaks and BigWig tracks.

**Step 2. Write the samplesheet.** The samplesheet is a CSV file that lists the sequencing reads, and all four of its columns are required. Put the condition or group identifier in `sample`, the absolute path to R1 in `fastq_1`, the absolute path to R2 in `fastq_2`, and an integer in `replicate`. The pipeline requires paired-end data, so `fastq_2` must be filled in. Two replicates of one condition carry the same `sample` name and different `replicate` numbers:

```csv
sample,fastq_1,fastq_2,replicate
CONTROL,/path/to/ctrl_rep1_R1.fq.gz,/path/to/ctrl_rep1_R2.fq.gz,1
CONTROL,/path/to/ctrl_rep2_R1.fq.gz,/path/to/ctrl_rep2_R2.fq.gz,2
```

**Step 3. Launch the minimal run.**

```bash
nextflow run nf-core/atacseq -r 2.1.2 -profile docker \
    --input samplesheet.csv --outdir results --genome GRCh38 --read_length 50
```

This command uses only the `docker` profile, where the test used `test,docker`, and it adds the samplesheet, genome and read length.

**Step 4. Take care when changing versions.** Both commands name the release with `-r 2.1.2`. When moving to a newer release, the reference advises checking the nf-core/atacseq releases page on GitHub for breaking changes and updating the version in the commands.